Nine attempts were marked as failures after being ended early in one Anthropic SWE-bench Pro run over 463 problems. Eight reached the per-turn cap of 16,384 tokens. The ninth was stopped by the evaluation environment's safety monitor, even though its work so far passed the tests, and excluding it would put the score at 96.5%. All nine belong to Claude Fable 5.2's run at `high` effort; the same model's `low` run had no attempt cut off by the cap.